**Q: What does `not_available` mean as a region in the Claude cost report? Is it an outage flag?**

It isn't related to outages. In `GET /v1/organizations/analytics/cost_report`, the legacy Claude API cost report for Claude Enterprise organizations (API key with `read:analytics` scope), the `inference_geos[]` filter narrows results to specific inference regions. It accepts three values: `global`, `us` and `not_available`. The last one matches rows where the region is unset.

```http
GET /v1/organizations/analytics/cost_report?starting_at=2026-03-01T00:00:00Z&inference_geos[]=not_available
```

To compare regions side by side, add `group_by[]=inference_geo`, which breaks each time bucket out into per-region values.